**How should I prepare EKS nodes to host Claude Managed Agents sandboxes? And do I write the RuntimeClass myself?**

For self-hosted Claude Managed Agents on Amazon EKS (`platform: eks` in `cma-values.yaml`), create a node group where `runsc`, gVisor's runtime, is registered as a containerd handler. The handler's name must be `runsc`. Those nodes need both a label and a taint:

- Label: `cma.anthropic.com/sandbox-node=true`
- Taint: `cma.anthropic.com/sandbox-node=true:NoSchedule`

The RuntimeClass is handled for you: the chart registers one called `gvisor` against the `runsc` handler. Beyond the node group, the cluster needs the upstream Agent Sandbox controller with its extensions and a network plugin that enforces NetworkPolicy.